# Decision guide: which workspace will my Terraform credential act in?

With the Anthropic Terraform provider on the Claude API, the workspace depends on the credential's type and its OAuth scopes. Find your credential below before deciding whether to set the provider block's optional `workspace_id`.

**You have a workspace-scoped Developer API key.** It acts in the workspace it is scoped to.

**You signed in with a login that isn't limited to `org:admin`.** The provider acts in the workspace you picked at sign-in. If you picked none, it uses the organization's default workspace.

**You use a federation profile that isn't limited to `org:admin`.** The workspace comes from the federation rule. When the rule covers all workspaces or more than one, the profile file's own `workspace_id` setting chooses, and the provider block's argument does not.

**You hold a personal key or service account key scoped to the organization.** Here the provider block does choose. Without `workspace_id`, the provider treats the key as organization-level. With it, the key acts in the named workspace and can also manage the organization resources that accept such a key. The provider stops with an error if the key can't use that workspace.

**You have an Admin API key, or a federation or login token whose only scope is `org:admin`.** These are organization-level credentials, and a block that uses one can't set `workspace_id`.

The two `org:admin`-only tokens differ in one respect. The login has no tie to any workspace. The federation token is tied to one, obtained the same way as for other federation profiles, although `workspace_id` can't pin it. That tie matters for organization webhooks: such a token can manage them only when its workspace is the organization's default workspace.